**Three `build()` calls behind a custom-traced Anthropic Java client**

Giving an Anthropic Java SDK client its own OpenTelemetry tracer provider together with the `CONTENT` content mode takes three nested builders, each closed by `build()`. Innermost are the trace options, which get the content mode. Around them are the OpenTelemetry options, which get the provider. Outermost is the client builder, which accepts the finished options through `openTelemetry(...)`.

```java
var envOptions = OpenTelemetryOptions.fromEnv();
var client = AnthropicOkHttpClient.builder().fromEnv()
    .openTelemetry(envOptions.toBuilder().tracerProvider(tracerProvider)
        .traces(envOptions.traces().toBuilder().contentMode(OpenTelemetryContentMode.CONTENT).build())
        .build())
    .build();
```